The 2026 State of AI Agents Report measured how far organizations had taken AI agents beyond simple automation. Its underlying survey, run by Anthropic and the research firm Material among over 500 technical leaders, found that 57% of organizations deployed agents for multi-stage workflows, with 16% running cross-functional processes across multiple teams. Anthropic published these figures in an article on December 9, 2025.